`Ctrl+Enter` and `Ctrl+X Ctrl+S` both send queued messages immediately in Claude Code v2.1.275 or later, and the draft currently in the input goes with them. Shell mode is the exception, because there the key only queues your command. Terminal support separates the two bindings. In a terminal that doesn't report extended keys, `Ctrl+Enter` arrives as plain `Enter`, whereas `Ctrl+X Ctrl+S` works in any terminal.